A university teaching assistant reviews students' Java assignments with Claude. She has added a Java plugin and wonders when Claude is meant to reach for it, and what words in a request are meant to set it off.

In the MSApps Java LSP plugin from the Claude marketplace, the answer lies in a skill named `java-lsp`. Its description tells Claude to use the skill whenever it needs semantic intelligence on Java source, and it spells out what that covers: compile errors, type info, go-to-definition, find-references or call-graph context (which methods call which). The description also lists trigger phrases, among them "Java LSP" and "jdtls", the short name of the Eclipse JDT Language Server that the plugin relies on. A question about what type a student's variable has, or which methods call a given helper, falls within the cases the description names.